**Full on one cloud, and blocked from a repair**

A drone-survey firm opens a new AWS account for every client. Today Pilar is told that there is no room for another. Later she sees the same notice while restoring access on an account that has been connected for months.

"Account limit reached" in Claude Platform's Verification Portal concerns the cloud that was selected: her organization already has the most accounts that it can link on AWS. To link more, Pilar contacts the account team or Anthropic support.

The repair case is handled differently. If the message appears on clicking **Next** while she is granting access again to an account that is already linked, she contacts Anthropic support and says that the account is already linked.